On her first week of oncall, Aisha types a slash into Slack and scrolls the menu, hunting for the command that makes @Claude help with incidents. She doesn't need one. The README of the claude-tag-oncall plugin states: "There are no slash commands in Slack". Users ask @Claude in the channel in plain language, and the matching skill runs. Skill names such as `incident-postmortem` and `oncall-handoff` identify the parts of the plugin, while the README's example requests are ordinary phrases. In an incident channel, once the incident is mitigated, "@Claude write the postmortem" runs `incident-postmortem`. To run the rotation handoff by hand, "@Claude run the handoff" runs `oncall-handoff`. Aisha deletes the slash and writes her request as a sentence addressed to @Claude.